**Follow-up question or paused turn: two ways to send a second Skills request**

An application that uses Agent Skills (folders of instructions, scripts and resources run by the code execution tool) in the Claude Messages API sends a second request in two situations. Both reuse the container, the environment where the Skill executes, but they build the message history differently. The snippets use the Python SDK.

| | Follow-up question | Paused operation |
| --- | --- | --- |
| Trigger | The user asks something new | `response.stop_reason` is `"pause_turn"` |
| Assistant turn | Text blocks alone are enough | `response.content`, passed back as-is |
| Container | Earlier `id` beside the Skills | Earlier `id` beside the Skills |

For a follow-up, the assistant turn can be reduced to its text, since `container.id` carries the execution state:

```python
assistant_turn = {
    "role": "assistant",
    "content": "\n".join(
        block.text for block in response1.content if block.type == "text"
    ),
}
container = {
    "id": response1.container.id,
    "skills": [{"type": "anthropic", "skill_id": "xlsx", "version": "latest"}],
}
```

The new user message goes after that turn, and the code execution tool appears in `tools` again.

A `pause_turn` stop reason means the API paused a long-running Skill operation, and the response goes back whole:

```python
messages.append({"role": "assistant", "content": response.content})
```

That line belongs in a bounded loop, for example `for _ in range(max_retries)` with `max_retries = 10`, which breaks once `response.stop_reason != "pause_turn"`. Every pass calls `client.messages.create` with `container={"id": response.container.id, "skills": [...]}` and the same code execution tool.